No human analyst read any individual session, and only aggregate category-level statistics were used. User anonymity was maintained because the data was gathered through a privacy-preserving analysis tool that keeps all user information anonymous. Anthropic described these measures when explaining how it measured usage for its May 2026 study of Claude Cowork sessions, published as "How people are using Claude Cowork."